**Our team goes through a cloud provider for model access. The Claude Code base action only talks to Anthropic's own API, doesn't it?**

It is not limited to that. The Claude Code base action in anthropics/claude-code-action has a provider-agnostic design, meaning it is not tied to a single provider. It supports three: the Anthropic API, AWS Bedrock and Google Vertex AI. The Anthropic API is the default and needs an API key through the `anthropic_api_key` input. AWS Bedrock is selected with `use_bedrock: true` and Google Vertex AI with `use_vertex: true`, and both of those use OIDC authentication. If your cloud provider route is AWS Bedrock or Google Vertex AI, the base action supports it.